**Missing `roles`, `group_id` or `name` in Claude Admin API responses**

A script that reads RBAC data from the Admin API may find familiar fields absent once it sends Claude API version `2026-10-21`. If `roles` is missing after creating, listing, retrieving or updating an RBAC group, read `role_ids`. Where `group_id` used to appear when listing, adding or removing group members, the field is `rbac_group_id`. For RBAC roles that are listed or retrieved, `display_name` takes the place of `name`. The old names are no longer included in these responses.